**Five categories for summarizing a legal document with Claude**

Parties involved, main subject matter, key terms and conditions, important dates or deadlines, and any unusual or notable clauses: these five headings form the framework for a general legal summary in the Claude Cookbook's August 2024 summarization guide. After listing them, the prompt sets the output format with this line:

```text
Provide the summary in bullet points under each category. Wrap your entire summary in <summary></summary> tags.
```

The Python function that builds the prompt and sends it to `claude-sonnet-5-5` through the Messages API is `guided_legal_summary`, called as follows:

```python
legal_summary = guided_legal_summary(text)
```